Turning a Claude Enterprise chat message into a download queue requires two things per entry: the array that listed it and the right identifier. This Python function builds those pairs from a message in a Compliance API Get chat messages response:

```python
def downloads(message):
    for array, key in (("files", "id"),
                       ("generated_files", "id"),
                       ("artifacts", "version_id")):
        for entry in message.get(array) or []:
            yield array, entry[key]
```

Artifacts are the exception in using `version_id`. Each pair then goes to the content endpoint that belongs to its array.